**Q: Am I right that LZ Virtual Mail has tools that change things, like tagging mail or calling off a shred, and isn't read-only?**

That's correct. LZ Virtual Mail, which lets you manage LegalZoom Virtual Mail postal mail in Claude, lists several tools for organizing mail and changing its state. For tags there are `apply_mail_items_tags`, `create_mail_item_tag` and `delete_mail_item_tags`. Moving items has `move_mail_items`, and read status has `mark_mail_items_read` and `mark_mail_items_unread`. Two tools are named for cancellation: `cancel_mail_items_scan` and `cancel_mail_items_shred`. Some features depend on your account, plan, verification status and the actions available for each mail item, so a given action may not apply to every item.